**Generic habit versus deliberate use: a comparison from the frontend-design skill**

The frontend-design skill in the anthropics/claude-plugins-official repository instructs Claude on distinctive interface design, and it often does so by setting a generic habit against a more purposeful alternative. The table gathers these contrasts for labels, structure, motion and cards.

| Area | What the skill flags as generic | What it asks for |
|---|---|---|
| Headlines | One word or phrase accented in italic, bold or a different color | Avoid the treatment |
| Labels | All caps, and unnecessary typographic labels above content | Avoid both; a label should encode useful information |
| Numbering | Markers like 01 / 02 / 03, used by many generic designs | Numbers only for a real sequence, such as a stepped process or timeline |
| Ambient motion | Fade-and-slide-up entrances on each section, hover transitions on every card | A single orchestrated moment: one page-load sequence or one reveal |
| Cards | Identical rounded cards, one border-radius regardless of hierarchy | Structure that informs rather than decorates |

The headline and label habits are what the skill calls the commonest tells of a generated page. The card pattern has its own name, the "SaaS-card kit," which also includes the same soft grey shadow, `rgba(0,0,0,.1)`, under each card and gradient washes used as decoration. The kit is listed as a trait of AI-generated design that is legitimate for some briefs but is a default.

Behind the structural rows is the principle "Visual structure is information," which covers outlines, borders, numbering, eyebrows, dividers and labels. Motion divides by trigger. Effects that the user did not cause should be sparing and serve only to draw attention, whereas motion responding to an action like opening, expanding or confirming is welcome when it shows what changed.